**Raw audio not working, Zoom Video SDK, Linux. What do I check first?**

Check PulseAudio. The Zoom Video SDK for Linux requires it for raw audio functions, and the video-sdk/linux skill of the Zoom plugin (a partner-built plugin in Anthropic's knowledge-work-plugins repository) labels PulseAudio setup the most common issue. Installing the package is only part of it, because you must also write a config file at `~/.config/zoomus.conf`:

```bash
sudo apt install -y pulseaudio
mkdir -p ~/.config
echo "[General]" > ~/.config/zoomus.conf
echo "system.audio.type=default" >> ~/.config/zoomus.conf
```

The resulting file holds `[General]` on the first line and `system.audio.type=default` on the second.